# Exercise with solutions: the deletion deadline of a Claude message thread

**Background.** With message threads, a beta feature of the Claude Messages API, a create request stores a conversation on the server and continue requests extend it. The conversation, system prompt and tools in a thread are deleted no more than 1 hour after the thread's last use.

**Problem 1.** An agent creates a thread at 09:00 and last uses it at 09:40. What is the latest time at which the contents can still exist?

*Solution.* 10:40. The limit runs from the last use at 09:40, so adding an hour to the 09:00 creation time gives the wrong answer.

**Problem 2.** At 09:55 the same agent sends a continue request that fails with a 400 error and the code `thread_fingerprint_mismatch`. Does the deadline move?

*Solution.* It stays where it was. That error is returned before the model runs, and it leaves the thread and its expiry time unchanged.

**Problem 3.** In what form is the data held until deletion, and who manages the key?

*Solution.* It is held in memory, encrypted, and is never written to durable storage. The server manages the encryption key.

**Problem 4.** The agent returns at 11:30 and tries to continue. What should its code expect?

*Solution.* The contents are gone by then. When the API can no longer continue a thread, it returns a 404 error with the code `thread_not_found`. The agent replays: it sends the full conversation, new messages included, in a new create request with `system`, `tools` and the required beta header value `message-threads-2026-08-12`.